`EnvironmentWorker`'s cleanup of memory files in a Claude Managed Agents self-hosted sandbox is tied to how the process finishes. This SDK worker, offered in Python, TypeScript and Go, keeps a session's local copy of each attached memory store under `/mnt/memory/`. Reaching teardown causes it to delete that copy. Being killed does not, and the files remain on your filesystem afterward.